**Making the case for a roadmap item with user feedback**

Pitching a roadmap item to leadership or drafting a product requirements document calls for the voice of users more than for summary statistics. Deciding on priority also takes related requests grouped together and an estimate of their impact. A spreadsheet workbook that Claude builds from user feedback can cover both needs. Representative, compelling quotes per theme are collected in its quote repository, and its feature request tracker supports the argument for or against prioritizing an ask.